# How to run the risks scan in business-pulse

The risks scan is the part of the business-pulse skill, in Anthropic's Small Business plugin, that checks connected tools against trigger conditions. These steps follow the skill's instructions to Claude.

1. **Send the checks together with the metric pulls.** The scan does not wait for the metrics to finish. Everything fires in a single tool-call batch, typically 8–15 parallel calls for a complete pulse (the skill's report).
2. **Check receivables.** Flag ledger invoices or aged receivables that are unpaid and more than 30 days past due.
3. **Check HubSpot deals.** An open deal with no activity for 7+ days is stalled. An open deal whose closedate is in the past has slipped.
4. **Check mail.** In Gmail or Microsoft 365, flag threads that are `is:important` or contain escalation keywords. The Watch List section searches mail with `search_threads`: `is:important OR is:starred` over the last 7 days; terms like "escalation," "complaint," "cancel," "refund" and "urgent" over the same period; and `is:unread` plus keywords like "deadline," "ASAP" and "today."
5. **Check payments.** Flag failed or pending PayPal, Square or Stripe payments over 200 in the business's currency. Put every Stripe or PayPal dispute opened in the window on the watch list.
6. **Check paperwork.** Flag sent DocuSign envelopes unsigned for more than 3 days, and flag Expensify when 5 or more expenses in the window have no receipt.
7. **Record failures.** If a call errors, the others continue as normal, and the failed source is listed under "Sources unavailable" at the bottom of the pulse.